Every night a script on Anika's build machine asks Claude Code to summarize the day's commits, with nobody at the keyboard. One morning there is no summary, and the log ends with:

```text
Cloud gateway <url> no longer accepts this session. Start `claude` and sign in again with /login.
```

In the real log, `<url>` is her company's gateway address. The machine is signed in through a Claude apps gateway, which has stopped accepting the saved session. An interactive start would open signed out and show `Cloud gateway session expired — run /login to reconnect.` Claude Code exits instead in a non-interactive run such as `-p`, in a background or other unattended session, and in any `claude` subcommand other than `claude auth`.

To recover, Anika starts `claude` in the same environment the script uses, runs `/login`, and then reruns her command.